**Can I get a webhook when a workflow run finishes?**

*I planned to have Claude Managed Agents call my webhook when a run ends. Which run event do I subscribe to?*

None of them, because workflow run events don't trigger webhooks. In the Claude Managed Agents beta, a workflow run is the server's background execution of a program that the agent wrote to run many agents, and you have two ways to see its events.

The first is the session's event stream, which is the primary thread's stream. Events such as `workflow_run.created` and `workflow_run.status_ended` arrive there. The second is listing the session's events, which returns the run events too. To detect the finish, look for `workflow_run.status_ended` through either route.